**Q: Does `claude_insights_report_viewed` capture every time somebody opens or downloads a Smart Report?**

Not every time. In Claude's Compliance API feed (`GET /v1/compliance/activities`), this activity covers views and downloads of a Smart Report (an aggregate analysis of organization usage) in its default rendering, which identifies no member of the organization. Viewing or downloading the rendering that attributes findings to individual members is recorded as a separate activity, `claude_insights_report_attribution_viewed`.

The event names the report in `report_id`. Its optional `admission_arm` says how the viewer was admitted: `"admin"` for an organization admin, `"delegate"` for a member allowed to run reports on a limited scope, `"share_recipient"` for a member the report was shared with, or `"unspecified"`.